**Migrating from `usage_report/messages` to `/v1/organizations/analytics/usage`. Can I keep my `limit` value as is?**

Check it first, because the unit changes. The legacy Admin API reports (`usage_report/messages` and `cost_report`) count time buckets, and the bounds depend on the bucket width:

| Width | Default | Maximum |
| --- | --- | --- |
| `1d` | 7 | 31 |
| `1h` | 24 | 168 |
| `1m` | 60 | 1,440 |

The beta Usage and Cost Analytics endpoints count rows, with a default of 20 and a ceiling of 1,000. So `limit=31` used to mean up to 31 daily buckets, but it now means 31 rows, which may be only a few days once you group by several values. An old `limit=1440` is above the new maximum.